An infrastructure team once had a wrong restart procedure slip into its shared answers document, unnoticed for days. Jonas, a site reliability engineer, wants every change to the answers Claude gives in Slack reviewed the way code is.

Claude Tag supports this through a skills repository, a git repository that an Owner registers and attaches to the channel. The team keeps its runbook, meaning its collection of settled answers, as a skill in that repository. Each change is then reviewed as a pull request, and a merged pull request syncs the update to the organization automatically.

Proposing a change isn't limited to Jonas or the Owner: anyone in the channel can ask Claude to draft the pull request. Once it is merged, the team checks the changed answer in a fresh thread, because a thread already underway keeps the skills it started with.